**`isError` or `is_error`? I keep seeing both in my TypeScript MCP client.**

They belong to different protocols. `isError` is the field on an MCP tool result, set when the tool itself failed. `is_error` is the field on a Messages API `tool_result` block. When `callTool` returns a result, the TypeScript client in the "Build an MCP client" tutorial maps one onto the other while building the block for Claude:

```typescript
toolResults.push({
  type: "tool_result",
  tool_use_id: toolUse.id,
  content: toolResultContent(result),
  is_error: result.isError === true,
});
```

`tool_use_id` ties the result to the `tool_use` block that requested it. `toolResultContent` is the tutorial's helper function that converts MCP content blocks into Messages API content blocks, since the two formats differ.